Suppose a task has to be done in a desktop program or on a website, and the software gives your code no programmatic interface. An agent that works through the screen can still use it. For Python or TypeScript developers, Anthropic's SDKs cover this case with a pair of toolsets, both currently in beta: the computer toolset for agents that act on a desktop, and the browser toolset for agents that act in a web browser.